**Comparing a group's team-memory access before and after a change**

To see how an RBAC group's access to Claude Code team memory shifted, read two values from the `claude_code_team_memory_acl_updated` activity returned by `GET /v1/compliance/activities` in the Claude Compliance API. The level granted by a `set` action is in `access_level`. The earlier level is in `previous_access_level`, which is also where a `removed` action reports the level taken away. A group joining the access list without having been on it has no earlier level, so `previous_access_level` is left out of that record.